# Design note: pixels, images and input checks in a desktop driver

**Scope.** This note covers a driver for `computer_toolset_20260801` built on the beta class `BetaAbstractComputerToolset20260801` in the Anthropic TypeScript SDK. The SDK leaves image sizing, coordinate conversion and validation to the driver.

**Image size.** The SDK never resizes an image, and the API rejects one that exceeds the model's image limits. On a large display the driver therefore returns a scaled screenshot. The capture size stays fixed for the whole session.

**Coordinate space.** Three pixel spaces exist: the display, the full screenshot and any `zoom` image. Every coordinate from the model is in pixels of the full screenshot. The driver converts incoming coordinates to display pixels and converts the pointer position back to screenshot pixels when it answers `cursor_position`. If the screenshot is half the display's size, `[640, 360]` from the model becomes `[1280, 720]` on the display. Conversion writes into a new array, since the arrays in `input` are shared with the message history.

**Zoom.** A `zoom` region is captured at display resolution and is not cut out of the scaled screenshot.

**Return types.**

| Tool | Returns |
|---|---|
| `screenshot`, `zoom` | `BetaScreenshotResult`, for example `{ data: await this.backend.pngBase64() }` |
| `cursor_position` | `BetaComputerCursorPositionResult` |
| every other tool | nothing, or one line of text for the model |

**Validation.** The SDK does not check `input`, the arguments that the model sent. The driver throws `ToolError` when a field is missing or malformed and when a `duration`, `repeat` or `scroll_amount` is one that the backend should not honor. A coordinate outside the display also raises `ToolError`, and the driver does not clamp it to the nearest edge.